**The usage-credits row on Pro, Max, and Ultra**

The usage-credits row is a line that `/usage` in Claude Code shows while usage credits are turned on. On Pro, Max, and Ultra plans, it reports your spend for the current month, measured against your monthly spend limit if you have set one. Without a limit, the row reads `Unlimited` and gives no spend figure at all.